Marcus once pasted an API key into his shell profile for a side script. Now Claude Code quits on launch with `Administrator policy requires a Cloud gateway sign-in on this machine`.

His company requires sign-in through Claude apps gateway, its own sign-in service, and Claude Code found another credential. He clears each one that applies:

- **`ANTHROPIC_API_KEY` or `ANTHROPIC_AUTH_TOKEN` in the environment:** unset the variable.
- **An `apiKeyHelper` in his settings:** remove that entry.
- **An API key saved from an earlier Claude Console login:** run `claude auth logout`.

```bash
unset ANTHROPIC_API_KEY ANTHROPIC_AUTH_TOKEN
claude auth logout
```

What follows depends on the session. One that selects a cloud provider with a `CLAUDE_CODE_USE_*` variable then starts with no sign-in. Marcus sets no such variable, so he starts `claude` and signs in with `/login`.